Last month's restriction on an end customer won't be visible on their Claude Platform user profile if it has since ended, so a history exists only when you save the actions as you read them. Whether you create, retrieve, update or list profiles, the response gives a one-value summary in `enforcement_status` next to a list of currently open actions, empty if there are none. Claude Platform on AWS doesn't always report actions in either field. That list is `enforcement_actions`.